The statistical-analysis skill in Anthropic's Data Analyst plugin separates two kinds of significance. Statistical significance means a difference is unlikely to be due to chance. Practical significance means the difference is large enough to matter for business decisions. The skill warns that a difference can be statistically significant and still practically meaningless, and it notes that this is common with large samples.